Take a job with ten million input tokens and one million output tokens on Claude Fable 5.2 or Claude Mythos 5.2. At the standard $8 input and $40 output per million tokens, it costs $120 USD. At $16 input and $80 output, the fast mode rates, the total is $240 USD. The $60 USD version, billed at $4 input and $20 output per million tokens, is batch processing.